**Where code, docs and templates go in a skill**

Executable code such as `process_data.py` or `validate.sh` belongs in scripts/. Documentation such as `api-guide.md` goes in references/, and a template like `report-template.md` goes in assets/. All three directories can be left out; only the main file, SKILL.md, is mandatory. This is the file structure Anthropic's guide to building skills for Claude sets for a skill folder.

```
your-skill-name/
├── SKILL.md
├── scripts/
│   ├── process_data.py
│   └── validate.sh
├── references/
│   └── api-guide.md
└── assets/
    └── report-template.md
```